**Can I upgrade both self-hosted Claude Managed Agents Helm charts in parallel?**

*To shorten downtime I'd like to launch the server chart and sandbox chart upgrades together. We have several environments.*

Run them in sequence. The sandbox chart comes only after the server chart's `helm upgrade` has succeeded. Upgrading it restarts the dispatcher, the component that manages sandboxes:

```bash
helm upgrade cma kubernetes/chart --namespace cma -f cma-values.yaml --wait
```

Repeat this once per environment, substituting that environment's Helm release name (`cma` directly after `upgrade`), its namespace (the value after `--namespace`), and its sandbox values file (`cma-values.yaml` here).

One kind of cluster is different. If you're on GKE 1.36.3-gke.1767000 or later and your sandboxes are on the `v1alpha1` API, follow the steps for your GKE version instead. Every other Kubernetes cluster uses the command above.